**A teammate lost the secret for one of our Anthropic API keys. Can I pull it back out with the Admin API's Retrieve API Key call?**

You can't. The Retrieve API Key endpoint of Anthropic's Admin API, `GET /v1/organizations/api_keys/{api_key_id}`, never returns the key's secret value, even though it is called with an Admin API key. The closest thing in the example response is a shortened hint:

```json
"partial_key_hint": "sk-ant-api03-R2D...igAA"
```

The `partial_key_hint` field in that example shows a few leading and trailing characters with the middle left out. The rest of the response describes the key, with fields such as `name`, `status` and `created_at`. If your teammate needs a new key of their own, they can create one on the API keys page in the Claude Console.